A mismatched email address is one reason an eligible person on a Pro, Max, or Ultra plan can be left without access. Suppose you gave one address on the waitlist, but your Claude account uses another, or your phone's Apple or Google account is linked to a different one. Access follows the address you submitted, so the mismatch can keep you out. This is how access works for Claude Duet, the research preview of Claude that you message like a person from an iPhone or Android phone.